**Q: I've been clicking around Zoom Marketplace for a while, looking for the URL my Android Video SDK app should call to get its token. Which page is it on?**

That value doesn't come from Zoom Marketplace, according to the Video SDK Android reference in the partner-built Zoom plugin (in Anthropic's knowledge-work-plugins repository). The variable you're trying to fill is `VIDEO_SDK_TOKEN_ENDPOINT`, described as the "Android app token fetch URL", and its value is found in your own backend deployment config.

The variable is required, so the reference expects it to be set. Zoom Marketplace is where the reference sends you for two other variables, `ZOOM_VIDEO_SDK_KEY` and `ZOOM_VIDEO_SDK_SECRET`, both under Video SDK app -> App Credentials.